A usage report for a Claude Managed Agents session can show a zero for web fetches even after the agent has used web fetch, and nothing is broken. The platform does not meter web fetch, so its counter is for information only and, at present, stays at 0. That counter is `web_fetch_requests`. It sits next to `web_search_requests` under `server_tool_use` in `session.usage`.